`GET /v1/memory_stores/{memory_store_id}/memories/{memory_id}` is the GetMemory endpoint in Claude Managed Agents (beta), called `retrieve` in the SDK. It fetches one memory, a text document held in a memory store. The `view` setting, which governs whether `content` is populated, defaults to `"full"` here. A request that says nothing about `view` therefore comes back with the memory's `content` included.